An insurance operations manager sees messages about "unexpected charges" land sometimes with the team that answers billing questions and sometimes with the team that handles complaints. Her fix so far has been to rewrite the category definitions again and again.

Retrieved few-shot examples address this differently. These are past tickets, already labeled, that are found by similarity to the new ticket and placed in the prompt. The Claude Cookbook guide "Classification with Claude" uses them with Claude Haiku 5.5 (`claude-haiku-5-5`) to separate similar categories, because they show concretely how tickets with similar language were labeled. For a ticket that mentions "unexpected charges", past "Billing Disputes" and "Billing Inquiries" examples help the model see the subtle difference. Her developer would embed the labeled tickets, fetch the 5 closest for each new ticket, and add them to the prompt with their labels. Some edge cases can remain ambiguous even so.